Does a streaming chat interface need to open a new stream when a Claude model refuses partway and a backup takes over? It doesn't, as the backup's events show up in the one already being read. The interface can't assume that it got an answer, though. Some refusals go unretried in a stream, so a check of the stop reason has to stay in the code. The component behaving this way is client-side fallback, the beta middleware in the Claude SDKs.